`POST /v1/user_profiles/{id}` reports access problems with three statuses when it marks a customer as eligible for zero data retention (ZDR) under the `platform-efs-attestation-2026-11-05` beta. A `400` can mean that your organization has no access to the eligibility list. A `403` means the credential lacks the developer role or higher, or your organization can't mark customers; in the latter case, check that the Platform Zero Data Retention terms were accepted and that the credential belongs to the organization serving those customers. A `503` means Anthropic couldn't check access, so try again.